Writing a small script to flag immature dependencies, Aisha searches README files of Model Context Protocol (MCP) extensions for words such as "draft" and "stable". The results contradict each other.

SEP-3392 (Extension Lifecycle, created 2026-09-25) gives her a dependable signal: the stage directory. In an `ext-<area>` repository, each extension's specification MUST be at `specification/<stage>/<name>`, where `<stage>` is `experimental`, `beta` or `stable` and `<name>` is a file or a directory. In this layout the extension names are illustrative:

```
ext-tasks/
  specification/
    experimental/
      partial-results.md
    beta/
      steering.md
    stable/
      tasks/
```

The directory MUST match the extension's stage and is the only required marker of it. An extension MUST NOT appear under more than one stage directory, so her script can read the path and get a single answer. It has to accept both files and directories as `<name>`.